The Serena plugin from the Claude plugin marketplace gives Claude its semantic code tools automatically once it is installed. From that point, a user asks Claude to find symbol definitions, locate references across the codebase or make targeted edits. Serena's listing offers three example prompts:

- "Find all references to the UserService class"
- "Show me where the authenticate function is defined"
- "Insert a logging statement after the validateInput method"